**What should my CMake file declare and link for a Zoom Video SDK bot on Linux?**

The CMakeLists.txt template in the Zoom plugin's video-sdk/linux skill sets a minimum CMake version of 3.10 and the C++14 standard. It locates glib-2.0 through PkgConfig, and it links the executable with `videosdk`, the GLib libraries, `pthread`, `z` and `lzma`. These are the relevant lines:

```cmake
cmake_minimum_required(VERSION 3.10)
project(ZoomVideoSDKBot)

set(CMAKE_CXX_STANDARD 14)

find_package(PkgConfig REQUIRED)
pkg_check_modules(GLIB REQUIRED glib-2.0)

link_directories(${CMAKE_SOURCE_DIR}/src/lib/zoom_video_sdk)

target_link_libraries(${PROJECT_NAME}
    videosdk
    ${GLIB_LIBRARIES}
    pthread
    z
    lzma
)
```

This excerpt omits the template's `include_directories` and `add_executable` blocks; the `add_executable` block lists the source files and comes before `target_link_libraries`.